Getting a Claude Managed Agent running from PHP takes two steps, because a session needs an agent that already exists. Step one defines the agent once; it is versioned and can be reused by many sessions. Step two opens a session that references it. In the PHP SDK both methods sit under the beta namespace: `$client->beta->agents->create()` for the definition, then `$client->beta->sessions->create()` for the session. The agent ID should be stored, so the first step belongs in setup rather than in the request path.